To save time, Olu planned to give Claude the Amplitude secret that his bookshop's reporting tool already uses. Then he found that he couldn't display its value again.

For the API key route of the Claude Tag Amplitude connector, a fresh secret key is the right move anyway. Generating keys requires the Manager or Admin role in Amplitude, so Olu needs one of those roles or a colleague who has it. The secret key should be dedicated to this connector and given a name that identifies Claude. That way it can be rotated or revoked without affecting the keys his other tools use.

Amplitude shows a secret key's value only once and can't display it again, so Olu copies it as soon as it appears. If he loses it, the fix is to generate a new secret key.